**Q: My team is split across Windows laptops, Macs and a Linux machine. I believe Reddit MCP Buddy covers all three operating systems. True?**

True. Reddit MCP Buddy, the plugin in the Claude marketplace on claude.com that lets you browse Reddit directly in Claude Desktop, is cross-platform. Its listing states that it "Works on Windows, macOS, and Linux," which matches the three systems on your team. The listing presents this cross-platform support as one of its reasons to choose the plugin, alongside the claim that no API keys are required because it works instantly in anonymous mode.